**The MCP OAuth flow and transports**

The OAuth authorization flow of the Model Context Protocol (MCP, version 2026-07-28) applies to HTTP-based transports. An MCP server that uses the stdio transport should retrieve its credentials from the environment instead. Because stdio servers run locally, a second option is open to them: credentials from libraries embedded in the server.